The sample behind Anthropic's May 2026 Claude Cowork study was collected at a capped rate, meaning a fixed maximum number of sessions per hour. It was not drawn as a fixed percentage of traffic. Anthropic stated the consequence directly: every number in the report is a share of sampled sessions and does not represent an absolute volume of Cowork usage.